**I expect to rewrite every Messages call when we move from Google managed to Anthropic managed Claude on Google Cloud. We have SDK code plus a few cURL scripts. How bad is it?**

The SDK side is smaller than you expect. Moving from Claude Models on Google Cloud (Google managed) to Claude Models on Google Cloud (Anthropic managed) means changing the import and the client, such as `AnthropicVertex` to `AnthropicGoogleCloud` in Python. Your Messages API calls stay as they are, apart from model IDs and features, which you need to check.

Your cURL scripts need more work. In each request, three parts change: the URL, the headers, and the body.